Amara is writing a dispatcher for a museum's kiosk-testing rig. It must recognize a request for the pointer's location among many other tool calls and note who made the request.

In the Claude Messages API, that request is a `ComputerCursorPositionToolUseBlock`, which has six fields:

- `type` is `"tool_use"`.
- `name` is `"cursor_position"`.
- `toolset_name` is `"computer"`.
- `id` is a string matching `^[a-zA-Z0-9_-]+$`, so it holds only letters, digits, underscores and hyphens.
- `input` is a `ComputerCursorPositionInput`, the input for getting the cursor's current (x, y) pixel coordinate.
- `caller` is a `ToolUseCaller`.

Her dispatcher can route on `toolset_name` and `name` together. For the question of who asked, she reads `caller`, which says which party invoked the call: the model directly, or a server tool on its behalf.